**Which time windows and currency does the Anthropic Terraform provider use when reporting effective spend limits?**

Every row of `anthropic_beta_effective_spend_limits` states both. The `items.period` attribute names the period that the row's effective limit and spend are reported for, and its available values are "daily", "monthly" and "weekly".

Currency comes from `items.currency`, the ISO 4217 code of the organization's billing currency. It is the unit for both money fields on the row: `amount`, the effective limit, and `period_to_date_spend`, the spend so far in the current period. Those two values are expressed in the currency's minor unit, which is cents for USD.